Spreadsheets, presentations and documents with a standard shape, checked by someone senior before going out, are typically the first jobs financial services teams hand to Claude. In such work Claude can, for example, do the drafting, leaving reviewers to concentrate on whatever calls for judgment. This characterization is Anthropic's, and it introduces the industry use cases in the guide "Claude for the financial industry."